**We rebuild `tools` each turn from whatever the user has enabled. Any catch with async calls?**

There is one. While a running result (`status: "running"`) is anywhere in `messages`, every Messages API request must still define that call's custom tool, even long after the call ended. If a user disables the tool and its definition disappears, you get the 400 error `only when the call's tool is a custom tool that the request defines`.

Restore the definition and keep sending it. Deleting just the call's late result (a follow-up to its first result) fixes nothing, since the running result needs the definition too. Don't be misled by the path at the start of the message: it points to the running result, possibly an old one, even when the request sends no new result.